**One check decides whether the beta header is needed**

Does the Claude API request send `billing_policy`? If not, it can go without the linked billing beta header. Keep in mind that Claude Platform OAuth is prerelease software offered as a Beta Service: it might not suit production use, and its behavior, parameters and endpoints can change while the beta lasts. A request that does send `billing_policy` needs the header `user-profiles-billing-2026-10-01`.